# Pixels and element references: two ways Claude operates an interface

Claude Platform offers two toolsets for work that happens on a screen, and they differ in how Claude identifies what to act on.

The **computer use tool** gives Claude a full desktop. Claude receives screenshots and answers with mouse and keyboard actions, so any application that a person can operate is within reach. Its place is arbitrary GUI (graphical user interface) interaction that more specific tools cannot handle: legacy software that has no API, steps that must be verified visually, and workflows that cross several desktop apps. In a Claude API request, the JSON entry is short:

```json
{
  "tools": [{ "type": "computer_toolset_20260801" }]
}
```

The entry carries no `name` and no display dimensions. Coordinates are expressed in the pixel space of whatever screenshots your application returns. To switch off an individual action, use the entry's `configs` field.

The **browser use tool** covers narrower ground. Your application drives a browser under its own control and sends back screenshots or page state. Along with clicks and typing, Claude can call member tools, the individual tools inside the toolset, that are aware of the page. Examples are `read_page`, `find`, `form_input` and `get_page_text`. These let Claude act on element references in addition to pixel coordinates.

```json
{
  "tools": [{ "type": "browser_toolset_20260801" }]
}
```

This entry also has no `name`, and its `configs` field turns individual member tools off. For a task that stays entirely inside webpages, such as filling forms, reading page content or moving across tabs, the browser use tool fits more closely than computer use.